To let Claude in Slack reach the subdomains of `example.com` while keeping it off `uploads.example.com`, put an allowing entry for `*.example.com` and a blocking entry for the upload host in the same bundle. The blocking entry is a Claude Tag blocked domain, and it halts sandbox requests routed through Agent Proxy to a host that would otherwise be reachable. Git operations and GitHub API calls in an Anthropic-hosted environment use a separate GitHub proxy, so a blocked domain leaves them untouched.